Multi-step organic search analysis may need several sources together, such as PageSpeed Insights, Bing Webmaster Tools, Google Business Profile, Google Analytics 4 (GA4), Google Search Console and search engine optimization (SEO) tools. For work of that kind, the Claude marketplace plugin Windsor.ai for Organic Traffic supplies an agent that acts as an organic search and SEO analyst, named `organic-traffic-analyst`.